**Is upgrading computer use just a matter of renaming the tool?**

It takes more than a new identifier. Upgrading an existing computer use integration on the Claude API changed the request shape and also changed tool handling, so both parts of the code needed attention. Teams could schedule that work when it suited them, because the beta versions released earlier stayed available after computer use left beta on August 19, 2026. The move in question went from `computer_20251124` to the toolset `computer_toolset_20260801`.